**Questions and answers on Dreaming and persistent memory in the Code with Claude workshop "Agents that remember"**

*What is Dreaming used for in this workshop?*
According to the workshop description, Dreaming is used to "batch-consolidate past transcripts into structured recall." It takes the transcripts an agent has produced in the past and consolidates them, as a batch, into structured recall.

*Does the workshop begin with Dreaming?*
No. Dreaming is the second of two steps. Participants start by wiring persistent memory, which is memory that outlasts a single session, onto a Claude agent. After that they turn to Dreaming and the past transcripts.

*Why would an agent need either step?*
The description frames the difficulty as one of forgetting. It says that each time a session is closed, the agent loses everything it learned. Persistent memory and Dreaming are the two things that "Agents that remember" has participants put in place in response to that loss.

*How long does the workshop take?*
"Agents that remember" lasts 45 minutes, and both the memory wiring and the Dreaming step fall within that time.

*What do participants leave with?*
The description promises that when the time is up, participants will have an agent that remembers across sessions. It also says that they will know how to set this up for agents of their own.